During a long refactor of a warehouse inventory app, a developer wonders whether Claude Code is re-processing the whole conversation on every turn. She has been working out ratios from raw token counts on a calculator.

In Claude Code v2.1.251 or later, `/usage` summarizes this. After the main conversation's first API response, the Session block gains a `Prompt cache (main)` line describing prompt cache use, meaning input served from cache instead of being processed again:

```text
Prompt cache (main):   14 requests · 91% of input tokens from cache · 2 misses (last 6m 10s ago, 310.2k tokens re-cached) · 1 expected rebuild (compaction or tool-result clearing) · warm (1h TTL, last activity 40s ago)
```

It reports the request count, the share of input tokens served from cache, misses, and whether the cache is warm right now. It covers the main conversation only, not subagents, and `/clear` resets it with the rest of the Session block.